**Troubleshooting: an MCP client gets `-32602` when it asks for a resource**

**Symptom.** A Model Context Protocol (MCP) client requests a resource by URI and the server answers with error code `-32602`, Invalid Params. The request looks well formed.

**Possible cause.** The resource does not exist. MCP currently reports a missing resource with the generic `-32602` code, so confirm that the URI points to something real before rewriting the request parameters.

**What is planned.** The MCP Filesystems Working Group is chartered to define typed errors for resource operations. The examples its charter gives are not found, already exists, precondition failed and permission denied. The goal is that a client handles a failure the same way whichever server produced it.

Two related items in the charter bear on the same situation:

- A metadata read called `stat` would tell a client, for one URI, whether the resource exists, how large it is and when it was last modified, without fetching the body. It is planned alongside create, update and delete operations for Resources.
- Optimistic concurrency control would specify how two writers avoid a lost update, meaning one write silently replacing another. It would also specify how a client creates a resource under a create-if-absent precondition, which allows creation only when the resource is not there yet.

**What not to do.** Do not write client logic that depends on typed resource errors, `stat` or preconditions as standard MCP features. They are in-scope work for the group, intended for one or more Extensions Track SEPs (MCP's numbered proposals), and `-32602` is the current behavior for a missing resource.